A marketing agency has just connected its Slack workspace and has a Terraform change ready that switches Claude on across its channels. The finance lead asks whether a monthly cap is in place by default.

Claude Tag has no monthly limit of its own until someone saves one in claude.ai. For that reason, check the Claude Tag spend limit before turning Claude on in a newly connected workspace.

The order for the agency is simple. First, someone checks the Claude Tag spend limit and saves one in claude.ai if the agency wants a cap. Only then does the developer apply the `anthropic_beta_claude_tag_slack_workspace` resource from Anthropic's Terraform provider with `enabled = true` in `settings`, which turns Claude on in every channel without its own value. The Claude Tag API behind that resource is in beta and limited to Claude Enterprise organizations.